When asked to cancel order O1, Claude did not give a final answer right away; it asked the application to run a tool. The April 3, 2024 Claude Cookbook recipe on building a customer service agent, written in Python with the `anthropic` SDK and configured for `claude-opus-5-5`, printed this as a text block and then a second block carrying the tool request:

```
ContentBlockToolUse(id='toolu_01W3ZkP2QCrjHf5bKM6wvT2s', input={'order_id': 'O1'}, name='cancel_order', type='tool_use')
```

That block gives the call an `id`, names the tool and supplies its arguments in `input`. The `stop_reason` on the response that contained it was `tool_use`.